Persistent memory for an AI agent can be built from Claude's memory tool together with context editing. A developer who wants a worked example of those two features used for that purpose can find one among the Tools and Agent Patterns recipes of the Claude Cookbook. It dates from May 2025 and carries the title "Memory & context management with Claude."